A product launched last week or a rule changed this morning falls outside a model's training data. An application that must answer about such things, and show which sources back the answer, needs live retrieval with attribution. On Claude Platform the web search tool fills that role: it gives supported models like `claude-opus-5-6` direct access to real-time web content, and citations to sources found in the search results come back with the response.